# The structure of a Claude for Government deployment

A Claude for Government deployment is arranged as a hierarchy of three levels: the tenant, its organizations, and their users.

**The tenant.** At the top sits the tenant, which represents the agency's overall deployment. A short list of people, called tenant administrators, manages it.

**Organizations.** One level down, an organization is a group of users who draw on a common pool of seats and follow a common set of policies. Each organization has spend caps of its own, along with its own owners, members, seat assignments, and configuration. Two organizations in the same tenant can therefore be run by different owners and set up in different ways.

**Users.** The third level holds the individual people. A user never belongs to more than one organization at a time. Two separate attributes describe each user:

| Attribute | What it decides |
|---|---|
| Role | What the user can manage |
| Seat tier | Which models the user can use, and how much |

These attributes answer different questions. The role concerns administration, while the seat tier concerns use of Claude. A user who has no seat tier is still able to sign in and look at their account, but that user cannot send messages to Claude.

**Check your understanding**

1. *An analyst works with two bureaus, and each bureau has its own organization. Can the analyst be a member of both at once?* No. Membership is limited to one organization at a time.
2. *Which attribute determines the models a person can use?* The seat tier does, not the role.
3. *Which level stands for the agency's deployment as a whole?* The tenant.